Requests pile up in the queue that a paralegal manages for a publishing house. She suspects that many are routine and that a few types cause most of the delay, but she has never had time to read the whole backlog and check.

Anthropic's legal team answered this question about its own queue with Claude. As told in Anthropic's guide "How teams at Anthropic use Claude Cowork," the team pointed Claude at 742 Jira tickets, its full legal intake backlog, and asked what the work actually looked like. The analysis reshaped how the team structures intake, meaning the way incoming legal requests are received and sorted. It addressed which categories can be templated, which need a human from the start, and where the queue was backing up and why.